# Using a plugin server in tasks, chats, and scheduled tasks

Tasks, chats, and scheduled tasks in the Claude tab of Claude Desktop on 3P share one per-device sign-in to a plugin's remote MCP server, available even where Code is turned off. Signing in doesn't approve tools: scheduled runs ask for approval just as they would for any MCP tool lacking a `toolPolicy` (tool permission) entry. To make this sign-in, the user opens the plugin under **Plugins** outside Code, clicks the button on the server's row, such as **Check status**, and follows it with **Connect**.